Fewer errors, better caching, cleaner agent patterns, and smoother model migrations are the four results Anthropic claims for developers writing Claude API code with the right details at hand. Those details include knowing when prompt caching applies, which parameters differ from one model generation to another, and which agent pattern suits a particular job. Anthropic captures them in the claude-api skill.